**When to use plan-validate-execute**

Plan-validate-execute, a pattern for Agent Skills with executable code, has Claude produce a structured plan that a script validates before execution. It is recommended in four situations:

- Batch operations
- Destructive changes
- Complex validation rules
- High-stakes operations

A task such as updating 50 PDF form fields from a spreadsheet shows the pattern in use: the planned edits are checked in a plan file before they reach the document.